**I just accepted the terms for one of our connectors. Does that bring it under the BAA?**

It doesn't. In a Claude Enterprise organization with the unified HIPAA configuration applied, accepting terms is what lets members use a connector: an Owner must do it for each connector managed in organization settings before anyone can use that connector. The acceptance adds no coverage under your Business Associate Agreement (BAA) with Anthropic. Connectors remain available but not covered, so members should keep protected health information out of them even after the terms are accepted.